A documentary studio has two hundred interview transcripts, and its developer is sketching a step that copies them to each parallel helper and gathers the notes afterward. That step isn't needed in Claude Managed Agents (beta).

The helpers belong to a workflow run, one execution of a program that the agent writes, and each works in its own session thread. All of a run's threads work in the session's sandbox, so every thread works with the same files. That includes the files of a memory store the session mounts. Transcripts placed in the sandbox once are there for every thread, and a notes file that one thread writes is among those shared files.

Conversations are separate. Each thread has its own conversation history, so one helper's exchange about an interview isn't part of another helper's history.